**The `multiagent` roster and version pinning**

A coordinator in Claude Managed Agents (beta) lists its child agents in the `multiagent` field, called the roster. The roster pins each child to the version current when the coordinator is created. Updating a child later does not affect existing coordinators, which keep delegating to the old version. Any update to the coordinator, whether to `multiagent` or another field, re-resolves the roster against the latest child versions. In the Python SDK:

```python
client.beta.agents.update(
    coordinator.id,
    multiagent={
        "type": "coordinator",
        "agents": [standards_researcher.id, lesson_writer.id],
    },
    betas=["managed-agents-2026-04-01"],
)
```